**Two different Claude models, both at `medium` effort. Shouldn't they spend about the same number of tokens?**

Not necessarily. On Claude Platform, effort is the setting that determines how many tokens Claude puts into a response, and Anthropic calibrates it differently for each model. A label like `medium` therefore describes a position on that particular model's scale, and the same label on another model does not behave identically. If you want to know what a level means for the model you are calling, send the same prompt at each effort level that the model offers and compare output tokens, thinking tokens and time. The counts you get depend on both the prompt and the model.